Two divisions of a logistics company each have a Slack workspace. Ingrid, a platform engineer, is tracing a Claude setting in one channel and suspects that the value is held for that channel under the other division's workspace. She wants identifiers that she can look up in Slack.

The `anthropic_beta_claude_tag_slack_channels` data source in the Anthropic Terraform provider, a public beta, has a place for them. Under `items.sources`, which names the settings level each value comes from, there is a member called `slack_grid_channel`. It appears in `items.sources.environment_id`, in `items.sources.guest_policy` and in `items.sources.instructions`. In all three it holds a read-only attribute named `slack`, which gives Slack's own identifiers for the channel under that other workspace.

For the environment that Claude's sessions run in, Ingrid reads `items.sources.environment_id.slack_grid_channel.slack`. For the guest policy, the path is `items.sources.guest_policy.slack_grid_channel.slack`.